**Our company runs staging and production as separate Claude Platform on AWS organizations. Where is the dropdown in the Claude Console that flips between them?**

There isn't one. For Claude Platform on AWS, the Claude Console doesn't support switching organizations. A Console session is scoped to the organization you signed in to, and that sign-in is federated through AWS IAM.

To look at production after working in staging, sign out of the Claude Console first. Then go back to the AWS Console and reauthenticate with the IAM role that belongs to the production organization's AWS account. The same two steps apply each time you move to another organization: sign out, then sign in again through AWS with the role for the target account.